HIPAA readiness is a data handling arrangement that you can request for Claude in Microsoft Foundry. It is meant for organizations that handle protected health information (PHI), and Foundry is an eligible service if you meet the requirements. A second arrangement, Legacy zero data retention (Legacy ZDR), is also available on request, limited to eligible customers and subject to Anthropic's approval.